A DevOps engineer wants to check a browser automation sample on a build machine that has no API key. The `exercise` script of the Browser Toolset Quickstart (anthropics/claude-quickstarts) needs none:

```bash
python exercise.py        # Python
npm run exercise          # TypeScript
```

It serves a small page on localhost, launches the driver with a policy that admits only that page, and sends the calls a model would send through the entry point the tool runner uses. Each `tool_result` is printed as the model would see it. Four calls are answered: `navigate`, `read_page`, a `left_click` on a `ref_N` from the read, and `get_page_text`, which shows what the click did. Two are refused with `is_error`: a `navigate` to the same page by `127.0.0.1`, and a `wait` longer than 30 seconds. The script exits non-zero if any call comes back differently.